**Q: If my WebSocket to Zoom RTMS drops, it comes back by itself, doesn't it? I wasn't planning to write any retry logic.**

It won't come back by itself. RTMS does not auto-reconnect, so reconnection is something you must implement. The RTMS guide in the Zoom plugin for Claude (`anthropics/knowledge-work-plugins`) shows a `close` handler with exponential backoff, meaning that each retry waits longer than the last:

```javascript
ws.on('close', (code, reason) => {
  console.log(`Connection closed: ${code} ${reason}`);
  
  // Implement exponential backoff
  setTimeout(() => {
    reconnect();
  }, retryDelay);
  
  retryDelay = Math.min(retryDelay * 2, 30000);
});
```

When the socket closes, the handler logs the code and reason and schedules `reconnect()` to run after `retryDelay` milliseconds. It then doubles the delay for the next attempt, capped at 30000 milliseconds, or 30 seconds.